Three analysts make up the whole research staff at a boutique investment fund. Much of what they need is locked inside reports full of charts and graphs, and a single document can take a whole morning. Their lead wants to compare far more companies than three people can read.

Anthropic's article "Building AI agents for startups," published November 3, 2025, describes BlueFlame tackling this for lean investment teams. BlueFlame used Claude's vision capabilities, its ability to work with visual content, to process financial documents rich with charts and graphs, compressing document analysis time from 4+ hours to minutes. According to Anthropic, the platform supported an average of 30 client queries daily and automated simultaneous comparison of hundreds of companies, letting small teams perform institutional-scale analysis that previously required large technical departments.